A unique referral link was waiting at https://claude.ai/invite for Claude.ai users who logged into their account between May 22 and June 4, 2025. Finding that link was the starting point for anyone who wanted to earn entries by bringing first-time users to Claude.ai. The promotion that used it was Anthropic's Claude 4 Invite Sweepstakes.